**Q: I keep reading about Datadog's Temper and losing the thread. What's the underlying idea, and if it's so good, why wasn't everyone already building software like that?**

Temper is Datadog's kernel that verifies specifications written by agents and deploys the systems they describe. The idea behind it is that each artifact should be small enough to fit in a person's head. The approach has a long history. Anthropic's July 21, 2026 article on Temper says high-assurance software, such as aviation and financial systems, has been built this way for decades. Cost kept it from spreading: according to the article, achieving that rigor with humans was too expensive for general software until agents entered the picture.